Drafting a hold notice takes the matter's tracking status, its facts and the house style, and the Litigation Counsel plugin (`litigation-legal`) of anthropics/claude-for-legal keeps each in its own file. Status and the `legal_hold` fields sit in `matters/_log.yaml`. The counterparty, facts and key custodians (from `internal_owners`) sit in `matters/[slug]/matter.md`. The hold template pointer, privilege marking and escalation norms sit in `CLAUDE.md`. All three are under `~/.claude/plugins/config/claude-for-legal/litigation-legal/`, which is where `/legal-hold` loads its context.